Vibecode's implementation of Claude moved quickly, according to Anthropic's case study on the mobile app builder. The case study says Claude's reliable code generation meant Vibecode didn't need extensive error-handling infrastructure. It describes the API integration as straightforward, with predictable outputs that allowed rapid movement from testing to production.